**Asking Claude to check back later in the same task**

Luis, an event planner, has Claude compare caterer quotes in a task on his computer. One quote arrives only after lunch, so he sets a phone alarm to return and continue.

Reminders in tasks cover this. Claude Desktop v20.12914.0 (2026-12-31) added them for tasks on the user's computer, in third-party (3P) deployments where scheduled tasks are allowed. Luis asks Claude to remind him or to check back later, for example "Check back at 2 p.m. and add the last quote." Claude goes on in the same task at that time.

The time can slip. Claude continues later than requested if it is still working in that task, if it is waiting for an answer there, or if Claude Desktop is closed.